To receive a single person's camera through Zoom RTMS, an app watches the `PARTICIPANT_VIDEO_ON` and `PARTICIPANT_VIDEO_OFF` events and selects the `user_id` it wants. It requests that stream with `VIDEO_SUBSCRIPTION_REQ` over the signaling socket, then awaits `VIDEO_SUBSCRIPTION_RESP`. Only one participant camera is carried at once, so a later successful request displaces the earlier stream. The Zoom Plugin for Claude notes that the flow begins with a video media socket opened with `data_opt = VIDEO_SINGLE_INDIVIDUAL_STREAM`.